A university research computing admin, Priyanka, wanted remote coding sessions to carry on with just a notice when a cluster node had no working sandbox. She typed `Warn` into the Claude Desktop configuration, and soon students reported that their SSH sessions wouldn't start. Several staff who never use SSH also asked why the app wanted a restart.

Both effects come from `sshHostSandboxUnavailable`, the Claude Desktop key that decides what happens to Code sessions over SSH on a host where the policy's sandbox can't start. It expects `refuse` or `warn` in lower case, and every other non-empty value, `Warn` included, is read as `refuse`. Changing the value to `warn` gives her the behavior she meant. The restart prompt is expected: after the key changes, Claude Desktop asks users to restart it, whether or not they use SSH.